From a terminal, Amara can log in to her cloud VM and run `git push` without storing a key there, because her laptop's SSH agent is forwarded over the connection. When she asks Claude, through Claude Desktop, to commit a fix on the same VM and push it, the push has no credential to use.

She is working in an SSH session, which runs Claude Code on the remote machine. Claude Desktop connects with SSH agent forwarding turned off, so the workaround that serves her in the terminal doesn't carry over. Any command that needs a Git credential, `git push` among them, requires one that is set up on the remote machine. Amara sets up a Git credential on the VM and then starts a new session.